**Start with every tool off, then switch on five**

A low-cost researcher in Claude Managed Agents (beta) has to open files, search through them and reach the web, and it needs nothing beyond that. The way to get exactly this set is to disable tools by default and enable five by name. In Python, the value below is passed as `tools` when the worker is created with `client.beta.agents.create`:

```python
research_tools = [{
    "type": "agent_toolset_20260401",
    "default_config": {"enabled": False, "permission_policy": {"type": "auto"}},
    "configs": [{"name": n, "enabled": True}
                for n in ("read", "glob", "grep", "web_fetch", "web_search")],
}]
```

The off-by-default switch is `"enabled": False` in `default_config`, and the exceptions are the `configs` entries of `agent_toolset_20260401`.